**Separating permission wait from tool run time**

When a tool call in Claude Code takes a long time, the delay may come from waiting for a permission decision or from running the tool. Claude Code's beta traces record those two periods in separate spans, so a trace shows which one it was. The wait appears as `claude_code.tool.blocked_on_user`, and the run appears as `claude_code.tool.execution`. Both are children of the tool call's `claude_code.tool` span.